Millennium's digital risk analyst, a Claude-powered AI teammate for the investment firm's risk managers, provides secure, auditable analysis in three ways, according to Anthropic's August 2026 article on the partnership. It logs its reasoning. It tests its actions in sandboxed environments. And it requires human experts to evaluate its decisions and approve them.